**Lookup guide: which company set this marketing cookie for Anthropic's websites?**

Anthropic's Services work without marketing cookies. These cookies exist to help Anthropic reach users whom it, its service providers and its business partners think may want the Services, to supply aggregated reporting, and to indicate when a person has been shown marketing content. None of the listed marketing cookies is first-party, and all have targeted marketing as their purpose. The cookie's name and domain point to its provider.

- **The name starts with `_fb`.** Facebook set it, on anthropic.com or claude.ai. `_fbc` lasts 2 years and `_fbp` lasts 90 days.
- **The name starts with `_rdt`.** It comes from Reddit, on anthropic.com or claude.ai. `_rdt_uuid` and `_rdt_cid` each last 1 year.
- **The name is `_ttclid`.** This is TikTok's cookie on anthropic.com or claude.ai, with a 90-day lifespan.
- **The domain is twitter.com.** Twitter's `guest_id`, `guest_id_ads`, `guest_id_marketing` and `personalization_id` each last 348 days.
- **The domain is t.co.** Twitter also provides `muc` and `muc_ads`, at 400 days each.
- **The name starts with `_uet`.** Microsoft set it, on claude.ai or claude.com: `_uetsid` for 1 day, `_uetvid` for 390 days and `_uetmsclkid` for 90 days.
- **The name is `MUID`, on bing.com.** This is Microsoft's as well and lasts 390 days.

Google is the sixth provider. Anthropic lists its Google Advertising cookies as one group with various names, domains and lifespans.